Access Transparency works per workspace and in one direction: it turns on for one workspace at a time and can't be turned off afterward. Its job is to record Anthropic personnel access to the data it covers. On Claude Platform and on Claude Models on Google Cloud (Anthropic managed), any of three actions on a workspace triggers it: turning on Enterprise Frontier Safeguards (EFS, in beta), attaching a customer-managed key, or turning off Anthropic Human Review. Companies that offer EFS to customers have different rules in the organization that carries customer traffic.